**Sorting review cases by time**

Two moments can order a list of review cases in the Claude platform's beta Compliance API: the time Anthropic sent the case, and the time of the case's latest change. A caller interested in arrival time picks `"created_at"`, while one following recent changes picks `"updated_at"`. Those two strings are the values of the type `BetaComplianceReviewCaseOrderBy`, which sets the sort field.